**Default effort for Opus 4.6 and Sonnet 4.6 in Claude Code**

The default effort level in Claude Code changed for Pro and Max subscribers in version 2.1.117, released April 22, 2026. On Opus 4.6 and Sonnet 4.6 the default became `high`; it had been `medium` before. The change as released named those two subscription plans and those two models only.